# Decision guide: pin a custom Agent Skill version or track the newest?

Each custom Agent Skill uploaded through the Claude API's Skills API has versions. A Messages request selects one through the `version` field of its `container` entry.

**Pin a version for production.** A pinned entry means later Skill updates never change deployed behavior. In the Python SDK the value looks like this:

```python
container = {
    "skills": [
        {
            "type": "custom",
            "skill_id": "skill_01AbCdEfGhIjKlMnOpQrStUv",
            "version": "skver_01AbCdEfGhIjKlMnOpQrStUv",
        }
    ]
}
```

**Pin a version when prompt caching matters.** Skills are part of the system prompt's cacheable prefix. With `"version": "latest"`, a newly published version that edits the Skill's description can invalidate that prefix. A pinned reference is not moved by someone publishing a new version.

**Use `"latest"` while developing**, so each iteration is picked up without editing the request.

**Finding an ID to pin**

| Situation | Where to look |
| --- | --- |
| You just created the version | The create-version response |
| You want to choose among existing versions | The List Skill Versions API |
| You want whichever version is newest now | The Skill's `latest_version_id`, or `GET /v1/skills/{skill_id}/versions/latest`, which resolves it in one call |

The last row describes requests sent without the older `skills-2025-10-02` beta header. There `latest_version_id` holds a version ID like `"skver_01AbCdEfGhIjKlMnOpQrStUv"`. Requests that still send the header receive `latest_version` instead, an epoch-microsecond string such as `"1759178010641129"`.

Whichever ID you store, treat it as a string. A value made only of digits still needs quotes in JSON or YAML.